The cURL option `--aws-sigv4` takes a value of the form `aws:amz:<region>:<service>` for requests signed with AWS SigV4. For Claude Platform on AWS, the service name is `aws-external-anthropic`, and the region must be the one in the endpoint URL. Getting either wrong produces a generic signature-rejection error with no specific diagnostic. For an endpoint in `us-west-2`, the option is:

```bash
--aws-sigv4 "aws:amz:us-west-2:aws-external-anthropic"
```